**Q: One of my tools just won't work under Claude Code's Bash sandbox. Can I let that one tool out without switching the whole sandbox off?**

Yes. List it in `sandbox.excludedCommands`, an array of command patterns naming commands that Claude Code runs outside the sandbox. The key is unset by default, so nothing is excluded until you add entries.

```json
{
  "sandbox": {
    "excludedCommands": ["docker compose *"]
  }
}
```

Know what you're giving up. The list isn't a security boundary. An excluded command still goes through the regular permission flow, but it can run unsandboxed, with the same access to files, credentials, and hosts that you have.